For a quarterly slide, Amara needs a simple split between people and automation in her company's Claude token usage. Her current script lists every identity and sorts them into buckets by ID prefix.

She can skip that step with `group_by[]=actor_type` on the Claude API's Get Token Usage By Dimension endpoint, which is in beta and takes an API key with the `read:analytics` scope or an Admin API key:

```
GET /v1/organizations/analytics/usage?starting_at=2026-01-01T00:00:00Z&group_by[]=actor_type
```

The field `group.actor_type` names the kind of identity the usage is attributed to, and it has four values: `api_actor`, `federated_actor`, `service_account_actor` and `user_actor`. It is populated only when `actor_type` is in `group_by[]`. If Amara also groups by `actor`, the value matches `actor.type` whenever `actor` is set. This also covers federated identities, which have no tagged ID and so no prefix for her script to match.